To prove that a scheduled job really picks up new events, give it a known event to find. With Security posture on the Compliance API, that means waiting until a person attests to a security control and then running the job. A first run may store nothing, since these activities can become queryable later than the Activity Feed's usual 1-minute indexing lag; keep running it. The first half of the test is complete once the read loop has stored the new activity.